**What List organization users cannot tell you**

List organization users is no help for finding former members in the Claude Compliance API. A person appears there only while an active member of the organization and is dropped immediately upon removal. The Activity Feed still holds that person's historical activity for the full retention window, indexed by the `user_...` ID they had in the list.